A data scientist at a logistics firm has been asked to route customer messages to the right department. Marek has only a few dozen labeled messages, several of them tagged carelessly, and the routing rules are full of special cases. The conventional model that he trained performs poorly.

Classification with a large language model (LLM) such as Claude suits this situation. The Claude Cookbook guide "Classification with Claude" (May 19, 2024) names the conditions under which LLMs have succeeded where traditional machine learning has faced challenges: problems with complex business rules, and problems with low-quality or limited training data. Marek's project has both. The guide's own example works from just 68 labeled training tickets: it writes the class definitions into the prompt and adds relevant labeled examples retrieved from a vector database. Marek can follow that pattern, putting his routing rules in the definitions.